# Decision Guide: Which Kind of Concurrency Fits Your Claude API Workload?

Work on the Claude API can overlap at three levels. Pick the level by asking what is independent of what.

## Many separate tasks, and the job's finish time matters

Suppose a job classifies thousands of product reviews and someone is waiting for the whole set. Send the independent tasks concurrently. Where the task allows, also pack several items into a single request. After both changes, rate limits set the bound on how long the job takes. Packing changes what the model reads, so measure quality per item on your eval, the test set you use to check results.

## One task that splits into independent pieces

Use subagents. A subagent is a separate request with its own context, which handles one piece and returns only its finding. When the subagents run concurrently, the task waits for the slowest piece instead of the sum of all of them.

Expect a possible rise in cost. Each subagent reads a context of its own, and requests sent at the same moment don't share a prompt cache. If you work under a cost limit, compare it with the whole configuration, main agent and subagents combined.

## One response that calls several independent tools

This is parallel tool use, and the overlap happens in your code. Executing the calls one after another in a loop forfeits the saving. Run them concurrently, then return all of the results in one user message, with the results placed before any text.

## Summary

| What is independent | Approach | What to watch |
|---|---|---|
| Tasks in a job | Concurrent requests, packed items | Rate limits, per-item quality |
| Pieces of one task | Concurrent subagents | Combined cost |
| Tool calls in one response | Concurrent execution | Single results message |